A journalist has a query result in Allium Explorer showing funds flowing from a handful of wallets to several destinations. Rows of numbers will not help her editor, so she wants a picture of the flows and a single headline figure beside it.

The explorer-visuals component of the Allium plugin for Claude covers this. According to its description in the Claude marketplace, it attaches charts to Allium Explorer queries, and it is used when the user wants a chart, graph, pie, table, map, sankey, treemap, or value card on a query result. A sankey, a diagram of flows between sources and destinations, suits her wallet data, and a value card suits the headline figure. She asks Claude for both, and explorer-visuals attaches them to her Explorer query.